**Content that a stored thread may be unable to absorb**

Not everything can be appended to a conversation that the Claude API holds as a message thread (beta). A customer who uploads a photo into a chat that so far contained no images can break the next continue request. An agent using async tools can do likewise by sending a `tool_result` block marked `status: "running"`, or a follow-up `tool_result` block for that call. Continuing also fails if the previous response contains a `compaction` block, or if the new messages include one with a summary. The error in these cases is a 404 coded `thread_not_found`.